Adoption gates decide whether the final configuration of a cost-reduction search for a Claude-powered app is accepted. There are three. Quality band requires a held-out score within a named band of the incumbent. Cost margin requires the candidate to be strictly cheaper beyond a registered margin. Mechanism requires the predicted cause of the saving to appear in the measurements. The joint confirm, the last run testing model, prompt and effort together, is judged against them, and they are registered before that run fires.